The prompt behind a real estate listing tool has grown three paragraphs of format rules: open with a headline, keep the description brief, use bullets for amenities, end on the neighborhood. Listings written by Claude still vary, and the developer's habit is to add another rule each time.

Showing Claude an example of the output is more effective for consistency than abstract instructions about the format. The developer can replace the descriptive paragraphs with one sample of the finished shape:

```text
Output following this example format:

<listing>
  <headline>Short headline</headline>
  <description>A 40-word description.</description>
  <amenities>- Bullet points</amenities>
  <neighborhood>One sentence.</neighborhood>
</listing>
```

The sample displays the order, the tags and the style of each part, which the earlier rules had only described in words.